# Troubleshooting misleading numbers in a Claude API cost eval

The fixes below come from the eval harness in the Claude Cookbook guide "Cost Optimization on the Claude API" (August 9, 2026), which is written in Python.

**Symptom: a later trial may be benefiting from an earlier trial's prompt cache.**
Configurations should be compared from the same starting point. The guide resets the prompt cache on each trial by prepending a nonce, a value unique to that trial, to the system prompt:

```python
nonce = time.time_ns()
system = f"[trial {nonce}]\n\n" + SYSTEM_PROMPT
```

**Symptom: the reported cost of a multi-turn agent is implausibly low.**
Check whether only the last response is being priced. Each response carries its own `usage`, and the cost of a task is the sum over all of its turns. The eval then divides the overall total by the number of tasks. In this sketch, `adjudicate_fn` runs the agent on one task and returns its decision, summed cost and turn count:

```python
total, correct, turns = 0.0, 0, 0
for claim in EVAL_CLAIMS:
    decision, cost, n = adjudicate_fn(claim)
    total += cost
    turns += n
    correct += decision == claim["expected"]
per_task = total / len(EVAL_CLAIMS)
```

**Symptom: the model with lower token prices did not lower the bill.**
Look at the turn count. Cost per task is the measure to use, since a model with a higher sticker price can be the cheaper one when it needs fewer turns.

**Symptom: cost fell, and answers got worse without anyone noticing.**
The eval is tracking spend alone. Before optimizing, it should measure pass rate as well as cost per task; the pass rate fixes a quality bar that each cheaper configuration has to meet.